Anthropic may not offer async tools to a particular caller or for a particular session configuration, and it may also stop offering them. In any of these cases, a Claude Managed Agents (beta) request to create a session with async tools fails, and the options are contacting support or dropping `async_tools` from the request. You can recognize this case by a 400 response with code `async_tools_unsupported` whose message includes `is not available for this session`.